DNS changes at a large insurer's software arm take weeks of tickets, and its claims-letter drafting tool has no public website. Sign-in callbacks go to a host on an unrelated domain. The engineer wonders whether brokers can be let in without waiting for the network team.

If Anthropic invoices the organization for API usage and it buys no prepaid credits, it has invoiced billing, and these obstacles don't block publishing. For Linked billing, the beta Claude Platform OAuth feature that lets customers link their organizations to an app, such an organization proves no domain. The app needs no homepage to be published, and the rule for redirect URIs, which otherwise ties non-local ones to the homepage's domain, doesn't apply. One prerequisite remains: client authentication has to be set up first. After that, the engineer clicks **Publish app** in the Claude Console and confirms with **Publish app** in the dialog box.